**Are Claude Managed Agents sessions stateless like a one-off request? What's stored, and for how long?**

They are stateful resources. That includes sessions running an outcome, the beta feature in which an agent iterates toward a defined result while a grader checks it against a rubric. A session's transcript persists until you delete it, so reaching the outcome does not remove it.

As for zero data retention (ZDR), the feature is not eligible. There is one exception, which is self-hosted Managed Agents under Legacy ZDR. Outside of that case, treat outcome sessions as not covered by ZDR, and delete transcripts yourself when you no longer want them stored.